**My understanding is that a Zoom chat bot can get its token without anyone logging in, but posting as a user needs that person's consent. Have I got it right?**

You have. The authentication comparison in the Zoom Plugin's API Selection Guide (Anthropic's knowledge-work-plugins repository) describes two OAuth flows. The Zoom Team Chat API, which posts as a user, relies on the authorization_code flow; it requires user login and consent, and the token covers the user's data only. The Zoom Chatbot API, which posts as a bot, relies on the client_credentials flow; no user login is required, and the token covers bot actions only.